**My Python script sends the outcome event to a Claude Managed Agents session. Should I add a "go ahead" message so the agent knows to begin?**

Leave it out. In Claude Managed Agents (beta), an outcome is a target result plus a rubric for judging it, and the `user.define_outcome` event both sets that target and triggers the work. The agent begins on receipt, so no additional user message event is required. With the Python SDK, this one call to an existing session is enough:

```python
client.beta.sessions.events.send(
    session_id=session.id,
    events=[
        {
            "type": "user.define_outcome",
            "description": "Build a DCF model for Costco in .xlsx",
            "rubric": {"type": "text", "content": "- All figures are in a single .xlsx file with clearly labeled sheets"},
        }
    ],
)
```

You can still send `user.message` events later to steer the work, but they are optional.